Staff at a public aquarium want Claude to read tank-sensor history. A developer notices that the old internal dashboard already has a data endpoint and proposes a shortcut: point Claude's connection at that web app and use just the one path.

A route on a Claude Enterprise MCP (Model Context Protocol) tunnel doesn't narrow to one path. A route maps a name to an internal host and port, and it exposes every path there to Claude and to any process that can reach the tunnel's proxy. The dashboard's other pages would be exposed as well.

Route only to MCP servers that require OAuth. The one other valid target is their authorization server, when sign-in needs it. That server needs a route if it's inside your network or its source-IP allowlist blocks Anthropic. For the aquarium, this means serving sensor history from an OAuth-protected MCP server and routing to that.